An Activity Feed response from Anthropic's Compliance API holds a `data` array of activities next to three paging fields: `has_more`, `first_id`, and `last_id`. The example shows one activity of type `claude_chat_created`, with its organization, its `actor`, and the related chat and project IDs.

```json
{
  "data": [
    {
      "id": "activity_01DeFgHjKmNpQrStUvWxYzAb",
      "created_at": "2026-04-10T08:09:10Z",
      "organization_id": "org_01Wv6QeBcDfGhJkLmNpQrSt8",
      "organization_uuid": "abcdef01-2345-6789-abcd-ef0123456789",
      "actor": {
        "type": "user_actor",
        "email_address": "user@example.com",
        "user_id": "user_01TuVwXyZaBcDeFgH2JkLmN4",
        "ip_address": "192.0.2.34",
        "user_agent": "Mozilla/5.0..."
      },
      "type": "claude_chat_created",
      "claude_chat_id": "claude_chat_01CdEfGhJkMnPqRsTuVwXyZa",
      "claude_project_id": "claude_proj_01KGp4eZNug9ri4kE35RSppq"
    }
  ],
  "has_more": true,
  "first_id": "activity_01DeFgHjKmNpQrStUvWxYzAb",
  "last_id": "activity_01DeFgHjKmNpQrStUvWxYzAb"
}
```